A board member distrusts forecasts that assume sales keep climbing, while the chief executive thinks flat-sales forecasts are too gloomy. The analyst preparing their meeting pack has to serve both readers.

The sample hiring report `hiring_decision.md` in anthropics/claude-cookbooks presents both views for the fictional TechStart Inc, whose figures are invented. It models post-hiring runway, the months that cash will last, in two cases.

The conservative case assumes no revenue growth and gives 32.9 months. The second case is a month-by-month projection with revenue compounding at 15% month over month. Each row tracks revenue, net burn (spending minus revenue) and cumulative cash.

July 2024 shows $333,500 of revenue, $256,500 of net burn and $9,614,500 of cash. Net burn falls to $6,706 in November 2024 and to -$80,788 in December. The report names November 2024, five months post-hire, as the break-even point.